**Q: I've got messages flowing from my chat app into Claude Code. Is there a special channel API for Claude to answer back?**

Replies go through an ordinary MCP tool rather than a channel-specific message. A channel is an MCP server that pushes events into a Claude Code session, and it can be one-way or two-way. A one-way channel, such as an alert forwarder, only delivers events for Claude to act on. A two-way channel, such as your chat bridge, also exposes a standard MCP tool that Claude calls to send messages back. This is called the reply tool.

Your server implements the actual sending, for example by posting to the chat platform when the tool is called. Channels are in research preview, and Team and Enterprise organizations must explicitly enable them.